While reviewing a pull request, a senior iPhone developer at a retail chain sees a colleague implementing a Zoom Contact Center callback that takes error and detail arguments. The form looks old to her, and she wants to confirm which one the team should use.

The Contact Center versioning reference in the partner-built Zoom plugin, kept in Anthropic's knowledge-work-plugins repository, singles out this iOS deprecation. The callback `onService:error:detail:` is deprecated, and `onService:error:detail:description:` is preferred.

```
onService:error:detail:               // deprecated
onService:error:detail:description:   // preferred
```

The newer signature adds a `description:` part at the end. The reference also lists, among known drift patterns, deprecated callbacks that are preserved for backward compatibility but replaced in newer signatures, so an old form still being present does not make it current. Her review comment should ask for `onService:error:detail:description:`.